**Why Claude Desktop shows a short code when a user opens GitHub**

A user who opens the built-in GitHub connector for the first time may see a short code while the system browser loads GitHub's device-authorization page. Signing in then takes three actions on that page: typing the code, checking the access being requested, and approving. This is the OAuth device flow. Claude Desktop deployed on third-party inference uses it for the local GitHub connector whenever the admin's `managedMcpServers` entry, the one with `server` set to `github`, includes a `clientId`.